**`TIME_MATTERS`**

`TIME_MATTERS` holds the latency pressure sentence in the Claude Cookbook's Python notebook "Multi-agent teams under latency pressure and budgets". Its wording is: "Time matters here: do not spend time that can be avoided, and the earlier a correct result is obtained, the better." When `latency_pressure` is on, the sentence goes at the end of the lead agent's task prompt and at the end of the brief that each helper agent receives. Otherwise an empty string is added.

```python
time_matters = TIME_MATTERS if latency_pressure else ""

# in the lead's run_agent call:
#   task=question + time_matters,
```